The order of events, the response already under way and the people involved each get their own heading in the incident brief from the `/brief` skill of Anthropic's legal plugin. Events are summarized chronologically, as far as the available sources allow, under "Timeline". Response work that has already happened, drawn from email and chat, goes under "Internal Response". Relevant people inside and outside the organization, as identified from the connected sources, appear under "Key Contacts".